**A teammate registered our vault credential as `https://MCP.Example.com:443/tools/`, while the agent declares `https://mcp.example.com/tools`. Do we need to fix one of them?**

No, those two match. Claude Managed Agents (beta) normalizes the credential's `mcp_server_url` and the `url` of the Model Context Protocol (MCP) server before comparing them: it lowercases the scheme and host and strips default ports and trailing slashes. Capital letters in the host, an explicit default port and a final slash are all ignored.

Three kinds of difference do break the match: another path (`/v2/tools`), another subdomain (`eu.mcp.example.com`), or a non-default port (`:8443`). When the vault has no matching credential, the session attempts to connect to that server unauthenticated.